A sell-side banker is profiling a family-owned manufacturer whose shares do not trade, and the last profile he saw had a share price graph in the lower right corner. He asks what goes there instead. The fsi-strip-profile skill, in the investment-banking plugin of Anthropic's anthropics/financial-services repository, makes that bottom-right quadrant of the first page depend on the type of company.

For public companies, the quadrant shows a one-year stock price chart plus the top shareholders. For private companies, it shows recent developments, or ownership and M&A history. The manufacturer's slide would therefore use the space for its latest developments or for who owns it and which deals it has done. In either case the quadrant sits at x=5.0, y=3.7 and measures 4.7 inches wide by 3.5 inches tall.